Opening a fresh terminal to manage a self-hosted Claude Managed Agents stack that runs the mock sign-in provider (throwaway data only, as it gives out administrator tokens to anyone who reaches it) calls for one step before any `docker compose` command. The setting that names both Compose files does not carry over from the terminal where you first made it. Repeat it in each new shell by exporting `COMPOSE_FILE`:

```bash
export COMPOSE_FILE=docker-compose.yml:docker-compose.oidc.yml
```